**Q: My long image-analysis run came back with `stop_reason` set to `"pause_turn"`. Shouldn't the SDK's tool runner have kept going on its own?**

That stop reason means the Claude API paused a very long turn server-side. As of the Claude Cookbook zoom-tool notebook, published November 22, 2025, the Anthropic Python SDK's beta `tool_runner` did not yet resume such turns itself. The caller needs a loop around the runner that replays the transcript and continues. The notebook rebuilds the message list this way, where `final` is the paused message returned by `runner.until_done()`:

```python
snapshot = {}
runner.set_messages_params(lambda params, _out=snapshot: (_out.update(params), params)[1])
messages = [*snapshot["messages"], {"role": "assistant", "content": final.content}]
```

It then creates a new runner through `client.beta.messages.tool_runner` with those `messages`, and the turn continues where it left off.